**Question.** I thought streaming was a trade-off: you get live text from Claude but give up the finished message, so I'd need a second, non-streaming request to see token usage. True in Ruby?

**Answer.** No second request is needed. A single stream in the Anthropic Ruby SDK gives you both. Print the pieces with `stream.text`, then ask the same stream for `accumulated_message`, which waits for the end and carries the final usage:

```ruby
stream = client.messages.stream(
  model: :"claude-opus-5-6",
  max_tokens: 64000,
  messages: [{ role: "user", content: "Summarize the rules of chess" }]
)

stream.text.each { |text| print(text) }

message = stream.accumulated_message
puts message.usage.output_tokens
```

Keep the two calls in this sequence. If `accumulated_message` runs first, the stream is consumed and `stream.text` yields nothing.